An object with `"type": "spend_limit"` describes a per-user override set through `POST /v1/organizations/spend_limits` in the Spend Limits API for Claude Enterprise. It holds `id`, `created_at`, `updated_at`, `scope`, `amount`, `currency`, and `period`. The response below came from a request that passed only `scope` and `amount`, and it shows `period` as `"monthly"`. The amount is in minor units, so `"75000"` is $750.00.

```json
{
  "type": "spend_limit",
  "id": "spl_01RsTuVwXyZaBcDeFgHiJk",
  "created_at": "2026-05-11T10:02:44Z",
  "updated_at": "2026-05-11T10:02:44Z",
  "scope": { "type": "user", "user_id": "user_01AbCdEfGh" },
  "amount": "75000",
  "currency": "USD",
  "period": "monthly"
}
```